**Q: I administer our SSH hosts. After a Claude Desktop remote session goes quiet, how long does the engine process hang around, and does it still hold credentials?**

An idle Claude Code engine remains on the host, along with any credential Claude Desktop passed to it, until one of these occurs:

- The session is archived, deleted by the user, or removed by automatic deletion that you turned on for SSH sessions; each needs Claude Desktop connected to the host.
- Claude Desktop ends the engine to start a fresh one, or after some configuration changes.
- Claude Desktop replaces the host's remote server.
- The host restarts.
- On Linux or macOS, 30 days pass with no connection from Claude Desktop (1.52386.0 or later; Linux allows a shorter time).
- Someone ends the engine's process.